**`/anthropic-skills:pdf` and full skill names**

`/anthropic-skills:pdf` runs Anthropic's `pdf` skill in Claude Code by its full name. This form, `/` followed by the full name, is how to run a skill synced from claude.ai when another command has the same name.

```text
/anthropic-skills:pdf
```

To look up the full name of any synced skill, open `/skills` in the terminal and read the skill's row labeled `claude.ai sync`.